**Personal connectors versus Claude Tag connectors**

A personal connector is one set up on your own claude.ai account. It is separate from a Claude Tag connector, which an admin applies to a Slack channel. Personal connectors work in your one-to-one DMs with Claude. Claude can also use them in a channel, under two conditions: the task is your own, and you have allowed it first.